**Orchestrator-workers compared with simple parallelization**

The orchestrator-workers pattern in the Claude Cookbook differs from simple parallelization mainly in flexibility. A pre-defined parallel workflow has its subtasks fixed before any input arrives. In orchestrator-workers nothing is fixed that way: the orchestrator, which is the central LLM that delegates to worker LLMs, looks at the specific input and decides at runtime which subtasks to create. That runtime choice makes the pattern the more adaptive of the two.